Granting access and checking access happen at different levels in Claude Models on Google Cloud (Anthropic managed). When a request arrives, the required `claude.googleapis.com` permission is checked on a workspace or, for some permissions, on the Anthropic organization. When an administrator hands out an IAM role that contains those permissions, the grant is made on the Google Cloud project.